An analytics pipeline at a media company aborts its whole run at the first 503 from Claude Platform's Compliance API, and someone restarts it by hand each time.

Statuses 502, 503, 504 and 529 are transient in the Compliance API, so the pipeline can recover without help. The method is exponential backoff, in which each wait is longer than the last by a multiplying factor. One check comes first: if the `x-should-retry` response header is `false`, do not retry.

```python
def is_backoff_candidate(response):
    return (
        response.status_code in (502, 503, 504, 529)
        and response.headers.get("x-should-retry") != "false"
    )
```

The Python function covers the general rule only. Three cases are exceptions with their own handling: local sessions (those that run on users' machines) being temporarily unavailable, a delete that was not run, and security posture errors.